A 90% reduction in metadata tagging time is one of the headline numbers in an Anthropic customer case study. The speed gain came alongside a quality gain: the study states that image descriptions became significantly more accurate and more detailed. Both results followed the integration of Claude into a digital asset management platform for organizing and searching visual content, and the company that achieved them was Wedia Group.